A construction company's counsel is told by the project director to send a fierce letter to a subcontractor who walked off a job. Nobody has said what the company will do if the subcontractor ignores it.

Question 9 of the `/demand-intake` skill, in Anthropic's claude-for-legal litigation-legal plugin, addresses that gap under the heading of leverage and BATNA, meaning a party's best alternative. Asked for material demands or with `--full`, it has three parts. First, what gives the sender negotiating power: contractual rights, or factual, reputational or commercial leverage? Second, what happens on refusal: is the sender prepared to litigate, go public, or accept a smaller outcome? Third, what is the recipient's likely best alternative?

The skill explains why this matters: "If they don't think we'll sue, the demand is weak." Counsel can take the refusal question back to the director before any drafting begins.